For an internal catalog page at a hotel chain, a developer wants a printout of every Claude add-on that the company itself owns, leaving out staff members' personal ones. She has started writing a loop that requests one batch after another and stitches them together.

That loop is unnecessary with the Anthropic Python SDK. Its list method for the Plugins API, which serves Claude Enterprise organizations only, returns an object that fetches further pages by itself while she iterates:

```python
client = anthropic.Anthropic()

plugins = client.organization.plugins.list(owner_type="organization", limit=20)

# Automatically fetches more pages as needed.
for plugin in plugins:
    print(f"{plugin.id}: {plugin.name}")
```

Setting `owner_type="organization"` keeps organization-owned plugins and drops those owned by members. The `for` loop continues past the first page even with `limit=20`. Her Enterprise Admin API key needs the `read:plugins` scope.